**Q: I've written SQL for years and I'm evaluating Anthropic's Data Analyst plugin. What does it actually cover on querying, profiling data and making charts?**

Three of the six skills in the Data Analyst plugin (anthropics/knowledge-work-plugins) address those areas. A skill is a plugin component devoted to one subject.

For querying, `sql-queries` covers SQL best practices across dialects, common patterns and performance optimization. For profiling, `data-exploration` covers data profiling, quality assessment and pattern discovery. For charts, `data-visualization` covers chart selection, Python visualization code patterns and design principles. The plugin's other three skills are `statistical-analysis`, `data-validation` and `interactive-dashboard-builder`.